A Zoom meeting bot that loses its connection does not always start its own recovery. In the Zoom plugin's example Meeting SDK bot for Linux, from anthropics/knowledge-work-plugins, the status `MEETING_STATUS_RECONNECTING` produces just a log line saying the SDK is reconnecting. The bot's own logic runs for two other statuses:

```cpp
case MEETING_STATUS_FAILED:
case MEETING_STATUS_DISCONNECTING:
    handleDisconnection(iResult);
    break;
```

Returning to `MEETING_STATUS_INMEETING` with `reconnectionAttempt > 0` sets that attempt counter back to 0. All three branches sit in the `onMeetingStatusChanged` callback of the `MeetingBot` class.